**Q: I've avoided on-demand tool loading in the Claude API because I figured adding a tool mid-conversation would wreck my prompt cache. Am I right?**

No, `defer_loading: true` preserves your prompt cache. A deferred tool stays out of the initial system prompt and loads when tool search returns a `tool_reference` for it. Tool search can load that tool during a conversation without invalidating an existing cache entry.

What needs care is breakpoint placement. The `cache_control` property, which sets a prompt-cache breakpoint at a tool definition, belongs on non-deferred tools. One tool can't carry both `defer_loading: true` and `cache_control`. For the computer use and browser use toolsets, leave `cache_control` off an entry whose member tools are deferred and put the breakpoint on a non-deferred tool.